**Matching `.env` files on one Windows drive or all of them in Claude Code**

To cover `.env` files on every drive of a Windows machine, use the pattern `//**/.env` in a Claude Code permission rule. To limit the match to the C drive, name the drive as the first segment: `//c/**/.env`. The drive appears as `c` with forward slashes because Windows paths are converted to POSIX form ahead of matching, which turns `C:\Users\alice` into `/c/Users/alice`.

```json
{
  "permissions": {
    "deny": [
      "Read(//**/.env)"
    ]
  }
}
```